**Reading before and after values for MCP auto-connect settings**

Null `previous_` fields on a managed authorization record mean the MCP server had no auto-connect settings beforehand, as happens with every newly added server. Null values in the unprefixed fields mean no such settings remain afterwards. Comparing the two sets shows what changed. The Claude Compliance API writes this record whenever enterprise managed authorization settings are set, modified or cleared, even during the add or edit of a server, under the activity type `mcp_server_managed_auth_updated` in `GET /v1/compliance/activities`.